Before adding a reasoning allowance to his weather-aware sailing planner, Anders lists the request fields it already sends to Claude Opus 4.5: tools for tides and wind, a setting that controls tool selection, and custom randomness values. He asks which ones survive.

The allowance is extended thinking, the deprecated mode that uses `budget_tokens` and the only thinking type on Claude Opus 4.5. It constrains his request in these ways:

| Field | With extended thinking |
| --- | --- |
| `tool_choice` | `auto` or `none`, nothing else |
| `temperature`, `top_p`, `top_k` | Limited while thinking is on |

The tools can stay, but any `tool_choice` value other than those two has to go. Anders should review his three sampling values against the sampling parameter limits for thinking. The Claude API's general rules for thinking with tool use also apply to extended thinking requests.